Learning about a company or contact, including recent news, likely priorities, an overview and fit with the ideal customer profile (ICP), is what `account-research` is for. Pulling CRM data, email, docs, transcripts and team chat into a single brief falls to `account-context`. Seeing who matters in a deal, their roles, influence and sentiment, who is absent and the best route in, calls for `stakeholder-map`. A personalized email or multi-touch sequence comes from `draft-outreach`, which enrolls the contact in a sequence only on request. These skills belong to Anthropic's Sales plugin.